The Google Sheets output spec of the tabular-review skill, in Anthropic's corporate-legal plugin, shares its "What not to do" list with the skill's Excel spec. It forbids three things: confidence percentages, truncated quotes and merged cells in the data region. It also requires that two sheets always be written: `_schema`, which holds the column definitions, and `_summary`, which holds counts, flagged columns and a verification reminder.